Devon is building an internal admin form for a logistics firm. An operator pastes an identifier into a text box and clicks a button to remove an old key configuration from the Anthropic organization. Devon wants to know what to validate in that box and where the value goes in the request.

The form should call Delete External Key, a beta organization endpoint of the Claude API. It takes exactly one path parameter, `external_key_id`, a string holding the ID of the External Key, with a maximum length of 2048. The value is placed in the URL itself:

```
DELETE /v1/organizations/external_keys/ekey_01AbCdEfGhIjKlMnOpQrStUv
```

Devon can treat the input as a string and refuse anything longer than 2048 before sending it. A valid ID alone doesn't guarantee success, because the Claude API rejects the deletion if any workspace still references that config.